**Which is riskier after the December 2026 Anthropic Terraform provider upgrade: assigning a string or comparing against one?**

Comparing is riskier, because nothing warns you. The provider release announced on December 15, 2026 included breaking changes that turned some arguments and attributes into objects.

Setting one of them as a string stopped `terraform plan`, so you found that mistake right away. Comparing one with a string gave no error, and it could make Terraform change, destroy, or create resources. Search your configuration for string comparisons on provider values, and read the planned actions before applying. The changelog in the `anthropics/terraform-provider-anthropic` repository has the full list and the steps.